The response from `client.beta.files.download(f.id)` exposes `arrayBuffer()`, which TypeScript code wraps in `Buffer.from` and passes to `fs.writeFileSync` to save an output file from a Claude Managed Agents (beta) session. Here `f` is a downloadable entry from `client.beta.files.list`. Its `filename` is untrusted and must never serve as a path, so the destination is built from `f.id`.

```typescript
import fs from "fs";

const outDir = `session_files/${session.id}`;
fs.mkdirSync(outDir, { recursive: true });

const resp = await client.beta.files.download(f.id);
const buffer = Buffer.from(await resp.arrayBuffer());
fs.writeFileSync(`${outDir}/${f.id}`, buffer);
```